`type`, `prefix`, `region`, `project`, `vault_url`, `mount`, and `namespace` are the `secret_store` settings that a self-hosted Claude Managed Agents server depends on to locate the vault credential secrets it has stored in a secret manager. Of these, `mount` and `namespace` are optional and belong to HashiCorp Vault. Editing any one of them hides earlier secrets from the server. The same thing happens if you delete the `secret_store` section or aim `address` at a different Vault. Putting the previous values back is the only way to make those secrets reachable again, so settle on them once.